The `zoom-video-sdk-android` skill, from the partner-built Zoom plugin in Anthropic's `knowledge-work-plugins` repository, states its use case in the `description` field of its frontmatter, the YAML block at the top of its `SKILL.md`. It is meant for custom Android video experiences, and it lists four elements: full UI control, session tokens, raw media options, and event-driven participant state.

```yaml
description: |
  Zoom Video SDK for Android native apps. Use when building custom Android video experiences
  with full UI control, session tokens, raw media options, and event-driven participant state.
```